**Annotated listing: the smallest Claude API request in C#**

This `Program.cs` sends one message with the Anthropic C# SDK and prints the reply.

```csharp
using System;
using Anthropic;
using Anthropic.Models.Messages;

AnthropicClient client = new();

var message = await client.Messages.Create(new MessageCreateParams
{
    Model = "claude-opus-5-6",
    MaxTokens = 1024,
    Messages = [ new UserMessageParam { Content = "Hello, Claude" } ],
});

Console.WriteLine(message);
```

**`using Anthropic;`** brings in `AnthropicClient`, the object through which calls are made.

**`using Anthropic.Models.Messages;`** supplies the non-beta request types, here `MessageCreateParams` and `UserMessageParam`.

**`AnthropicClient client = new();`** builds the client. One client type covers both families of message calls: `client.Messages` for non-beta requests and `client.Beta.Messages` for beta ones.

**The three properties** make up the whole minimal request. `Model` is assigned an ordinary string. `MaxTokens` is 1024. `Messages` uses C# collection syntax, the square brackets, around a single `UserMessageParam` whose `Content` is a string.

**`await client.Messages.Create(...)`** sends the parameter object and yields the response.

A beta feature, meaning one behind an `anthropic-beta` header, keeps this overall shape and changes four places in the listing:

| Place | Non-beta | Beta |
|---|---|---|
| Namespace | `Anthropic.Models.Messages` | `Anthropic.Models.Beta.Messages` |
| Call | `client.Messages.Create` | `client.Beta.Messages.Create` |
| User message | `UserMessageParam` | `BetaUserMessageParam` |
| Flag list | none | `Betas = ["<beta-flag>"]` |

Both namespaces define a class called `MessageCreateParams`, so that name reads the same in either version. The right one is the one that matches the client path being called. The client line is not in the table because it is identical in both.